While tidying the sign-in rules for her agency's Claude for Government tenant, Carmen finds an entry labeled **Anyone with IdP group** above an email domain rule. It looks like clutter, and she is tempted to delete it or move it to the bottom.

That entry is an identity provider group rule, and changing it can relocate staff. Removing it, or moving it lower, can move people already in its organization at their next sign-in. Sign-in rules run every time someone signs in and the first match wins, so the email domain rule could match those people instead and point them to a different organization.

A move ends the person's active sessions and costs them their seat and role in the organization they leave. Before touching the rule, Carmen should work out which remaining rule would match its members and where that rule sends them.